`eligible` is the status that marks Anthropic's approval of an Enterprise Frontier Safeguards (EFS) platform application on Amazon Bedrock. A company serving Claude to its own customers checks for it with:

```bash
aws bedrock get-trusted-access-program \
  --program-identifier anthropic-efs-platform \
  --region us-east-1
```

Once approved, it turns off EFS and Enterprise Data Controls for the account, which could end the account's zero data retention, and then enrolls:

```bash
aws bedrock put-trusted-access-program-account-enrollment \
  --program-identifier anthropic-efs-platform \
  --opt-in enabled \
  --region us-east-1
```